Ahead of application season, a grant-writing service wants to forecast its Claude spending and see how its traffic relates to its rate limits. Its dashboard plots one input number per call, and that number is tiny next to the funder guidelines included in every prompt.

A small figure is expected when prompt caching works well on the Claude API. The `input_tokens` field counts only tokens after the last cache breakpoint, so it is typically much smaller than the total input sent. Understanding both costs and rate limits takes all three `usage` fields: `input_tokens`, `cache_creation_input_tokens` for tokens written to the cache, and `cache_read_input_tokens` for tokens retrieved from it.

The dashboard should plot each separately and sum them for the total. They are charged differently: 5-minute cache writes cost 25 percent more than base input tokens, while cache reads cost much less, at a price that differs by model.